A travel-planning agent on a self-hosted Claude Managed Agents server hands each city on an itinerary to a helper agent. Late in a long session it can no longer start helpers, even though the earlier ones finished and are sitting idle.

The helpers are subagent threads, and `limits.max_live_subagent_threads` (`CMA_LIMITS__MAX_LIVE_SUBAGENT_THREADS`) caps how many of them one session holds at once. The default is `25`. When a session reaches the limit, its agent can't start another subagent.

Idle helpers are the cause here. A thread keeps counting until it's archived or terminated, so 25 finished but idle threads fill the default allowance. The developer can see that old threads are archived or terminated, or raise the value in the YAML settings file to anything from `1` to `4000`. Agents that belong to dynamic workflow runs don't count toward this limit.